**Q: We're planning to run several of the finance agent templates from Anthropic's repo together. Does the month-end close agent take input from any of the others?**

It does, from the `gl-reconciler` agent. The Month-End Closer managed-agent template in anthropics/financial-services receives `handoff_request` events from `gl-reconciler`. Each such handoff carries verified breaks, and the Month-End Closer folds those breaks into its close commentary. The direction is from `gl-reconciler` to the Month-End Closer: the reconciler sends the event and the closer receives it. This input supplements the closer's own work, which consists of accruals, roll-forwards and variance commentary.